**Q: What sits behind the Lyrenth plugin? I've worked with page readers before, and I want to know whose index it uses and how large that index is.**

Lyrenth says the plugin is backed by its own web index, which it describes as independently built. Its Claude marketplace listing puts the size at over 1.9 billion pages and the growth at about 50 million pages a day. Both figures are Lyrenth's own claims, and both are stated loosely: the total is "over" 1.9 billion, and the daily growth is "about" 50 million. The listing also says that reads through the plugin, which converts public URLs into clean Markdown, resolve through Lyrenth's shared cache.